**Design note: who can approve a tool call in a Claude Managed Agents session**

In Claude Managed Agents (beta), a custom tool call whose `evaluated_permission` is `ask` waits for a `user.tool_confirmation` event with a `result` of `"allow"` or `"deny"`. The TypeScript reference custom tool loop (for `@anthropic-ai/sdk` 1.19.0 or later) has a specific rule for these events: whichever confirmation for a call is processed first is the decision, regardless of its sender.

**What the rule enables.** The loop builds each call's state from the session's events, which is how it survives a reconnect or a restart. An approval sent by a previous run of the process therefore still counts, and another client can approve as well. When an allow arrives, a prompt that is still waiting for that call ends.

**What the rule exposes.** A script can send the same event and approve its own call if it can use any of these:

- an API key
- a Claude API access token
- a self-hosted worker's cloud credentials

**First control.** Keep all three kinds of credential out of the script's reach.

**Fallback control.** Where that separation isn't possible, the confirmation event alone doesn't show that your user agreed. Store the user's answer in your own record before sending it to the session. Then execute an `ask` call only when that record says allow. A confirmation that a script sent for itself has no matching record, so the tool doesn't run.